**Omitting `keep` counts as unsupported on a thread**

Three uses of context editing make the Claude API return a 400 error when the request includes `thread` (message threads, beta header `message-threads-2026-08-12`). The first is `clear_tool_uses_20250919`. The second is the thinking edit with a `keep` value other than `"all"`. The third, easy to miss, is the thinking edit with no `keep` at all. That leaves one supported option, written out explicitly: `keep: "all"` on `clear_thinking_20251015`.